**`stop_reason` and the fate of tool calls**

`stop_reason` determines how tool calls are treated when a response under Resumable Messages (Claude API, beta) has no `available` resumption token.

| `stop_reason` | Client action |
| --- | --- |
| `tool_use` | Add this response's `content` to the turn's `assistant` message, then handle client tools. Earlier responses can have tool calls too. |
| `refusal` | Don't run the response's tool calls. |
| `schema_enforcement_failed` | Rare. Discard the response, and don't run its tool calls. |